# Self-test: checking and labeling a Claude Enterprise project cost report

These exercises cover Usage and Cost Analytics API reports grouped by claude.ai project and project tag, a beta feature for Claude Enterprise organizations with access to project tags. A project tag is a key and value, such as `cost_code` and `CC-4410`, set on a project.

**1. Which Python SDK request gives a total to check November's grouped report against?**
The same request with both group-by values removed, which returns one row for the whole range:

```python
rows = client.beta.organization.analytics.cost.list(
    starting_at="2026-11-01T00:00:00Z",
    ending_at="2026-12-01T00:00:00Z",
    limit=1000,
)
```

**2. The grouped rows miss that total in the last few decimal places. Is something wrong?**
No, that is rounding. Beyond rounding, the `amount` values from every row on every page should add up to the total, and a larger gap needs investigating.

**3. The sums agree. Does that prove each charge belongs to its cost code?**
It doesn't. People choose the project for their work and the tags on it, and Claude doesn't verify that the work belongs to either.

**4. Which dates fetch November 2026 project names from Get Chat Project Usage or Get Project Usage in the Claude Enterprise Analytics API?**
`starting_date=2026-11-01` and `ending_date=2026-12-01`, because the end date is exclusive.

**5. A PHP job reads `claudeProjectId` from a report row. What is the mistake?**
That is Java's spelling. PHP uses `claudeProjectID` and matches it to `projectID`, whereas Java matches to `projectId`. Both read `projectName`. C# and Go use `ClaudeProjectID`, `ProjectID` and `ProjectName`.